**We run an online shop and also do outbound sales. What would we actually use Autosheet's bulk AI processing for?**

Autosheet, the Claude plugin that runs an agent in Google Sheets, names five uses for its row-by-row bulk processing with AI. Two match your business closely: enriching and categorizing product catalogs for e-commerce and merchandising, and enriching and scoring leads for sales outbound through bulk web search. A third is generating, rewriting and translating content at scale for SEO and localization. The remaining two are more general. Autosheet can classify large datasets, and it can clean, standardize and deduplicate messy data. Its marketplace listing puts the speed of this processing at up to 1,000 rows per minute.